The issue card is how an issue appears on the Kanban board in the Canopy build plan, a specification for a JIRA-like app in Anthropic's archived repository anthropics/riv2025-long-horizon-coding-agent-demo. Each card has 12px padding, a white background, an 8px border radius and a subtle shadow. It displays the issue type icon and key, a summary of at most 2 lines, a story points badge if set, up to 3 labels, and a bottom row with the assignee avatar and due date. A click or the Enter key opens the issue, while Space selects the card.